Nightly tests for a crossword clue generator assert that every reply carries some reasoning text, and a few fail at random. The generator uses Claude Sonnet 5.6 through the Claude API with `display` set to `"summarized"` in the `thinking` parameter, the setting that asks for a summary of Claude's reasoning. The assertion is too strict. Claude Sonnet 5.6 and Claude Opus 5.6 can return an empty thinking block under `"summarized"`, even in a response that ends normally. A better test reads the stop reason whenever the block is empty. It shows whether a refusal cut the reasoning off, or whether the output limit did, which appears as a `stop_reason` of `max_tokens`. When neither applies and the response ended normally, the test should accept the empty block and go on to check the answer.